Writing handover notes for a moving company's quote assistant, a departing engineer lists four generated files: `data/ca.crt`, `data/ca.key`, `data/tls.crt` and `data/tls.key`. His successor asks where the two CA files are supposed to end up.

The assistant uses an MCP tunnel on Claude Platform (research preview), installed by Helm without programmatic access, so the chart makes no API calls and people handle the CA. The certificate, `data/ca.crt`, gets registered in the Claude Console by hand. The private key, `data/ca.key`, goes somewhere durable and secure, because it signs a fresh server certificate at renewal time.

Renewal belongs in the notes with a date. The signing command gives the server certificate 90 days through `-days 90`, and the chart has no cert-renew CronJob when `setup.enabled` is false. The successor runs the signing step again with `-CAkey data/ca.key`.